Undocumented internals of the Anthropic C# SDK carry an upgrade risk. They are pieces of the library that are technically public, so application code can reach them, but they are neither intended nor documented for external use. The SDK's versioning policy lets such internals change in backward-incompatible ways without a new major version. A project that builds on them can break when the `Anthropic` NuGet package, the official C# client for the Claude API, moves up by a minor version.